**Q: Refusals in a batch of thousands would be annoying to chase down. Surely batch jobs are the ideal place for automatic fallback to another Claude model?**

It sounds like a natural fit, but the two features don't combine. The Batches API rejects the server-side `fallbacks` parameter, so leave it out of every request that you submit there.

`fallbacks` is the beta option (header `server-side-fallback-2026-07-01`, for example) that lets the Claude API retry a refused `claude-fable-5-2` request on a model such as `claude-opus-4-8` within the same call. You use it on direct calls through `client.beta.messages.create(...)` in the Python SDK. Batched requests go without it, and because fallbacks are opt-in, a request refused without them simply stops.